**Q: Over months of using Dispatch, Claude picked up a lot about how I like things done. If I copy everything to a project, where does all that end up?**

It lands in two places in the new private "Claude Dispatch" project. When you use "Copy to project" in Claude Desktop (Pro, Max, and Ultra plans) to save data from the retired Dispatch feature of Claude Cowork, your preferences, your ongoing work, and the notes Claude kept are copied into the project's memory and also into its Library. Size is the one exception. Any note larger than 100 KB goes only to the Library and isn't placed in the project's memory, so check the Library for your longest notes.